**Q: I found a file called report-spec.md in the Claude Security plugin. Who is it meant for?**

It is written for an agent. In the Claude Security plugin for Claude Code, kept at `plugins/claude-security` in the GitHub repository anthropics/claude-plugins-official, `report-spec.md` is addressed to the Security Lead. That agent assembles a report from the findings the workflow produced and writes it out as `CLAUDE-SECURITY-RESULTS.md`, which is the delivery step of the scan job. A comment at the top of the file names this audience and sets one condition on its use: "Load this file only when a scan reaches delivery." The full path is `plugins/claude-security/skills/claude-security/specs/report-spec.md`.